**Checking an image size against the ceiling**

Before sending high-resolution images to an agent that operates a user interface, a developer should compare their size with one figure: 2576px / 3.75MP. Nothing above that is within the supported range, while resolutions up to it work. The number is the maximum resolution of computer use on Claude Sonnet 5, which the model supports through `computer_toolset_20260801` and `computer_20251124`.